**The `state` field of an organization webhook endpoint**

`state` controls whether an organization webhook endpoint, a URL that receives Anthropic's events about your Claude API organization (beta), gets deliveries. Its values are `enabled` and `disabled`. This body for `POST /v1/organizations/webhooks/{webhook_endpoint_id}` stops deliveries:

```json
{"state": "disabled"}
```

Sending `"state": "enabled"` the same way turns the endpoint back on, and that also works when Anthropic was the one to disable it. Deleting the endpoint is the other way to end deliveries.